**How to check a Claude Code session that gives weak answers**

Use these steps when Claude Code shows no error but its responses fall short. The commands apply in the CLI, the Desktop app, and cloud sessions, since all three wrap the same Claude Code CLI.

**1. Confirm the model.** Run `/model` and compare the active model with the one you meant to use. Two settings can leave you on a smaller model than planned: a previous `/model` selection and the `ANTHROPIC_MODEL` environment variable.

**2. Look at the effort level.** Effort is the reasoning level of the session, and `/effort` displays its current value. Raise it for hard debugging or design work. The default differs from model to model, so read the value before assuming that you are below the maximum.

**3. Measure the context window.** The context window holds the conversation and the instructions loaded with it, and `/context` shows how full it is. When it is near capacity, choose one of two commands:

- `/compact`, run at a natural breakpoint in the work
- `/clear`, to start fresh

**4. Review standing instructions.** `CLAUDE.md` files that have grown large or gone out of date consume context and can steer responses, and so can the tool definitions that MCP (Model Context Protocol) servers supply. The `/context` output includes MCP tool token usage. For memory files, run the `/doctor` checkup, which flags oversized ones along with unused extensions. Before v2.1.205, `/doctor` opened a diagnostics screen that flagged oversized memory files and subagent definitions.

The full sequence at the Claude Code prompt:

```text
/model
/effort
/context
/doctor
```